A thinking summary is the condensed account of Claude's reasoning that the Claude API places in a `thinking` block's `thinking` field when `display` is `"summarized"`. Its timing depends on the model. With Claude Opus 5.6 and Claude Sonnet 5.6, the summary for a given block is delivered once the reasoning in that block has finished, and never while it's in progress. The rule applies block by block, so a response with several reasoning blocks follows it for each one. No setting in the request turns on live streaming of these summaries.